**Strict tool input over a stream: delivery timing**

Strict tool use (`strict: true` on a Claude API tool definition) has no single timing for streamed input. A strict tool's input can come in one piece when the call ends, or it can come one parameter at a time. Requests with a JSON output format are an example of the first pattern, and so are requests that Inference hooks govern: in both, the whole call arrives at the end. Streaming code should be written to accept either form.